Whenever a question gets tricky, data engineer Lena adds "think hard" or "think more" to her Claude Code prompt, believing this flips a switch. It does not. Claude Code passes "think", "think hard", and "think more" through as ordinary prompt text and doesn't recognize them as keywords.

The word that Claude Code does recognize is `ultrathink`. Placed anywhere in a prompt, it requests deeper reasoning on that turn, and Claude Code adds an in-context instruction to that effect:

```
Why does this nightly join drop rows? ultrathink
```

The request covers that single turn. The session's effort setting, which governs how much Claude reasons during the rest of the session, is left unchanged, so Lena has nothing to switch back before her next routine request.